A C# backend for a ferry-timetable kiosk used to switch off Claude's reasoning to keep answers quick. After the move to Claude Opus 5.6, calls come back with a 400 error, and the developer tries each effort level in turn, hoping one will accept the old setting.

None will. Claude Opus 5.6 keeps adaptive thinking always on, so a request carrying `thinking: {"type": "disabled"}` is rejected with a 400 error at `low`, `medium`, `high`, `xhigh` and `max` alike. The repair is to remove the field entirely. In C# and Go it is spelled `Thinking`; elsewhere it is `thinking`.

The kiosk still has a lever for cost. On Claude Opus 5.6, effort (`output_config.effort` in the Messages API) is the main control over how much the model thinks and what each request costs.